**I need a different system prompt for just one run in Claude Managed Agents. Do I have to update the agent and then change it back?**

You don't. On session create in Managed Agents (beta), pass `agent` as an `agent_with_overrides` object, which overrides the fields you supply for that session only. Its shape is `{type: "agent_with_overrides", id, version?, model?, system?, tools?, mcp_servers?, skills?}`, where `?` marks an optional field. As a Python value:

```python
agent = {
    "type": "agent_with_overrides",
    "id": "agent_abc123",
    "system": "Review this repository's test suite.",
}
```

Besides `system`, you can override `model`, `tools`, `mcp_servers` and `skills`, and you can include `version`. Other sessions on the same agent are unaffected by the override.